Keeping credentials protected and current is work for the organization that runs a Claude Enterprise MCP tunnel. Three items need to be replaced in time: the certificate authority (CA), the proxy's server certificate, and the connect token that authenticates the tunnel client. Three need protection under the organization's secrets-management controls: the TLS private keys, the setup token, and again the connect token.